**How to Draft an Initial Process Letter with the process-letter Skill**

The process-letter skill belongs to the Investment Banking plugin in Anthropic's anthropics/financial-services repository. These steps produce a first-round letter for a sell-side M&A process.

**1. Invoke it.** The skill triggers on "process letter", "bid instructions", "IOI letter", "bid procedures", "final round letter" or "management meeting invite". The plugin also has a command for bid instructions and process correspondence:

```
/process-letter [deal]
```

**2. Set the header.** It carries the date, the deal code name and the marking "Confidential". The letter is addressed to the prospective buyer.

**3. Write the six sections.** The Introduction gives a brief overview of the opportunity and the seller's objectives. The Process Overview lays out the timeline, key dates and expected number of rounds. IOI Requirements says what the buyer's indication of interest (IOI) should contain. Submission Details tells the buyer where to send it, the deadline date and time, and the format. The Confidentiality Reminder refers to the NDA and data room access. Contact Information lists banker contacts for questions.

**4. Spell out the IOI contents.** Ask the buyer for a proposed valuation range as enterprise value, the form of consideration (cash, stock, earnout, rollover), and its financing sources and certainty. Request its key due diligence requirements, an indicative timeline to close, any conditions or contingencies, and a brief description of the buyer and its strategic rationale.